`name` and `description` are read-only String attributes on each item of the `anthropic_beta_organization_webhooks` data source in the Anthropic Terraform provider. `name` is a short label for the webhook endpoint, and `description` holds notes about the endpoint. If no label was given, `name` is an empty string, and if no notes were given, `description` is an empty string too.